**Channel or workspace: choosing where a Claude Tag Bundle goes**

Attach Bundle, the beta Claude API endpoint that connects a Claude Tag Bundle to Slack, takes two kinds of target. Pick between them by asking where people should be able to use the Bundle.

**Everywhere in a Slack workspace.** Attach it to the workspace. The Bundle is then usable in the workspace and in every channel in it, so one call covers them all. Send `type: "slack_workspace"` together with `slack_workspace_id`, a string of 8 to 64 characters that starts with `slws_`.

**In a single channel.** Attach it to that channel, and the attachment makes the Bundle usable there only. A team trying out a Bundle in its own project channel would choose this. Send `type: "slack_channel"` together with `slack_channel_id`, a string of 8 to 64 characters that starts with `slch_`. The value to supply is the `id` of the channel object, not the `channel_id` that Slack assigns.

| Wanted reach | `type` | Identifier field | Prefix |
|---|---|---|---|
| Workspace and all its channels | `slack_workspace` | `slack_workspace_id` | `slws_` |
| One channel | `slack_channel` | `slack_channel_id` | `slch_` |

**In a group direct message.** This option does not exist. A group direct message takes no Bundle, and an attempt to attach one returns HTTP 400.

Whichever target is chosen, it must be set up before the call. Attach Bundle is not a way to bring a new channel on board, because attaching never sets a channel up.